**Entry name and manifest name of a Claude Code marketplace plugin**

The entry name and the manifest name are two separate identifiers for a Claude Code plugin installed from a marketplace, and they are allowed to differ. The entry name, listed in the marketplace's `marketplace.json`, is the install and enable key: it goes into `enabledPlugins`, the plugin's cache directory is named after it, and `claude plugin list` displays it. The manifest's `name` field is the namespace for the plugin's components, and Claude Code compares it when checking for name conflicts.

```json
{
  "enabledPlugins": {
    "<entry-name>@<marketplace>": true
  }
}
```